Not every mail server can carry alerts for self-hosted Claude Managed Agents. A usable one is reachable directly from the Managed Agents server, on port 587 or on a different port that you've configured. It also presents a certificate that the Managed Agents server trusts. If your company issues its own certificates, you can add your certificate authority to what the server trusts. Finally, the mail server has to offer STARTTLS, since that is the only way your server connects.